**`patches.json`: location and top-level shape**

`patches.json` is the working record of the fix job in the Claude Security plugin for Claude Code. The Security Lead agent writes it into the patch working ground, at this path:

```
<report dir>/.claude-security-run/patch-<ts>/patches.json
```

The file holds a single JSON object. That object has a `units` array, and each finding selected for fixing gets exactly one entry, called a unit, in the array.